**Dynamic workflows: the division of labor**

Dynamic workflows in Claude Managed Agents (beta) split a big job between the agent and the server. The agent's part is authorship: it writes a *workflow*, a program that runs many agents in phases and combines what they return. The server's part is execution: it carries the program out in the background, and that execution is a *workflow run*. While the run goes on, the agent is free to continue with other work or to end its turn.